**Questions an owner might ask about seasonal orders**

These answers describe what the inventory-planner skill in Anthropic's Small Business plugin instructs Claude to do.

*I have only a few months of sales data. What happens?*
Claude tells you how much history it has and asks one question, for a rough multiple describing your season. The skill's sample wording begins, "I have 120 days of history, so I cannot see your season in the data." If you give no multiple, the order is planned on the current rate and adjusted as that rate moves.

*Why does my buy list say a number came from my estimate?*
After six weeks, an adjusted number without a label is indistinguishable from a computed one. The label lets you recalibrate next quarter.

*How can I check an adjustment before stock is bought?*
Each seasonally adjusted line shows the current 28-day velocity (sales rate) next to the adjusted sizing rate. It also lists the seasonal factor and its basis, units on hand with days of cover at the seasonal rate, and a status such as ORDER NOW. If the factor looks too high, you can say so before the purchase order goes out.

*Why was my order cut after I mentioned when the season ends?*
Sizing 60 days of stock at the busy rate six weeks before the rush ends would buy a month of stock for demand that will not happen, and it would stay shelved until next year at the old cost.

*Can I order the larger amount anyway?*
Yes, with the capped and uncapped numbers both in front of you. A filter that keeps fine and only goes up in price may be worth carrying over. For other items, a slow off-season tail ties up cash.